**A tool shown as blocked by your organization**

When connector settings in Claude Desktop show a managed MCP server's tool as blocked by your organization, Claude's session no longer contains that tool. On third-party (3P) deployments, an administrator produces this result through the server's entry in `managedMcpServers`, whose `toolPolicy` field sets an approval state per tool. The state that takes the tool out of the session is `"blocked"`, shown here with a placeholder name:

```json
"toolPolicy": { "tool_to_remove": "blocked" }
```